**Who hooks Claude for Government up to our agency's login system, and is SCIM required?**

A tenant administrator, one of the people who manage the agency's overall deployment, does this on the Identity and access page. There they connect the agency's single sign-on and, optionally, directory provisioning (SCIM), so SCIM is not required. The single sign-on connection is shared by every organization in the tenant and is configured once. Connecting it doesn't admit everyone by itself: routing rules decide which organization each person joins, and a new person who matches no rule cannot sign in until a rule covers them.